**My webhook address keeps vanishing after I restart the MCP Inspector. Is that a bug?**

*Everything else I typed into Client settings is still there the next day, but this one field always forgets its value, and it's driving me a little mad.*

That behavior is intended. The **Webhook receiver (Events)** field in the MCP Inspector web client's Client Settings holds the public address of the Inspector's webhook receiver, and it is the one client setting that isn't saved. The value lasts for the life of the Inspector process, so after you stop and relaunch the Inspector you enter it again. The other client settings do persist: they are written to `client.json`, apart from the enterprise identity provider's client secret, which goes to the secret store.